**Turning off SSO for a Claude identity provider**

Turning off SSO for an identity provider in the setup portal also changes domain settings in a Claude parent organization. Require SSO, the per-domain setting that makes single sign-on mandatory, turns off on domains that route to that identity provider and to no other identity provider with SSO set up. Users on those domains can then sign in without SSO. The rule applies to multiple identity providers, in beta for parent organizations enrolled in centralized management on Enterprise plans and Claude Platform.